At 50+ endpoints, a SaaS API counts as large, and an MCP (Model Context Protocol) server wrapping it should use search + execute: two tools, `search_actions` and `execute_action`, in place of a tool for every operation. A small SaaS API is handled differently, with a dedicated tool for each action. Both cases are deployed as remote HTTP servers. These pairings come from the quick-reference decision matrix of `build-mcp-server`, the entry skill in Anthropic's `mcp-server-dev` plugin.